Four home-made converter functions clutter the Python backend of a genealogy app. They reshape tools, prompt messages and documents from its own Model Context Protocol (MCP) connection into something the Claude API accepts. The Anthropic Python SDK's client-side MCP helpers replace all four. They install with `pip install "anthropic[mcp]"`, require Python 3.10 or later, and share one module:

```python
from anthropic.lib.tools.mcp import (
    async_mcp_tool,
    mcp_message,
    mcp_resource_to_content,
    mcp_resource_to_file,
)
```

Each output has its own destination. Tools converted with `async_mcp_tool` go to `client.beta.messages.tool_runner()`, the beta tool runner that executes them automatically. Prompt messages converted with `mcp_message` go to `client.beta.messages.create()`, as do content blocks from `mcp_resource_to_content`, placed inside a message. File objects from `mcp_resource_to_file` go to `client.files.upload()`.

A value that the Claude API doesn't support, such as an unsupported MIME type, makes a conversion fail with `UnsupportedMCPValueError`.